A low-freedom section of an Agent Skill pairs a specific script, carrying few or no parameters, with exact instructions and specific guardrails. It suits operations that are fragile and error-prone, work where consistency is critical, and steps that must follow a specific sequence.

````markdown
## Database migration

Run exactly this script:

```bash
python scripts/migrate.py --verify --backup
```

Do not modify the command or add additional flags.
````

Here the opening line tells Claude precisely what to run, and the closing line is the guardrail against changes.